An audit finding landed on Jasmine Rao's desk: remove the command that lets developers browse and add plugins in Claude Code. She looked for a switch to hide it.

Claude Code has no managed settings key that disables or hides `/plugin`. The closest result comes from three controls combined: an allowlist that names only her marketplace, managed `enabledPlugins` entries for the plugins she supplies, and `disableSideloadFlags`.

```json
{
  "strictKnownMarketplaces": [
    { "source": "github", "repo": "your-org/your-marketplace" }
  ],
  "extraKnownMarketplaces": {
    "your-marketplace": {
      "source": { "source": "github", "repo": "your-org/your-marketplace" }
    }
  },
  "enabledPlugins": {
    "code-formatter@your-marketplace": true
  },
  "disableSideloadFlags": true
}
```

The `extraKnownMarketplaces` entry is there because the allowlist registers nothing by itself. Developers still see `/plugin`, but adding any other marketplace source is blocked by policy. An allowlist without a `{ "source": "skills-dir" }` entry also stops skills-directory plugins from loading.